**Q: First project with Claude Sonnet 5.6, in PHP. There's apparently a dial for how hard it works. What's it called, and where should I start?**

A: The dial is the effort level. In the Messages API it's `output_config.effort`, spelled `outputConfig.effort` in PHP and Java and `OutputConfig.Effort` in C# and Go. Claude Sonnet 5.6 has five levels, and a request that sets none runs at `medium`, which is also the suggested starting point:

```json
"output_config": { "effort": "medium" }
```

The exception is migrated code that ran without thinking, which should start at `low`. Leave `max` until you've tried the others. On Claude Sonnet 5.6 it can use many more tokens without improving the result, or it can reach the `max_tokens` output limit (`maxTokens` in PHP) and return no text.